Jason Clinton, Anthropic's Deputy CISO, argues that "an agent that drifts out of alignment with your intent is indistinguishable from an insider attack." In his CISO guide to agentic AI he links this to the history of insider risk, which the security industry spent 2019-2022 formalizing as a discipline distinct from perimeter defense. That work recognized that the most dangerous external attack vector is often one that compromises someone who already has legitimate access.